**Handing small changes to Claude Tag**

Claude Tag takes small, well-understood changes in a granted GitHub repository, such as outdated docs, an old config key name, or a dependency one version behind, and returns a draft pull request linked to the Slack thread.

```text
@Claude in acme/data-pipeline, the CSV export docs still describe the old date format. Update them to match the code and open a draft PR. Done means CI is green and the PR links back here.
```

The last sentence is a definition of done, a stated finish line that lets the session check its own work.